**Q: Which events should I handle first when reading a Claude managed agent's stream in Python?**

Start with three types: `agent.message` carries Claude's text in `event.content` blocks of type `text`, `agent.tool_use` gives the tool Claude picked in `event.name`, and `session.status_idle` means the agent has stopped and is waiting for input. With the Anthropic Python SDK on Claude Platform, iterate inside the stream's `with` block:

```python
with client.beta.sessions.events.stream(session_id=session.id) as stream:
    # send the kickoff message here, then:
    for event in stream:
        if event.type == "agent.message":
            for block in event.content:
                if block.type == "text":
                    print(block.text, end="", flush=True)
        elif event.type == "agent.tool_use":
            print(f"\n[tool] {event.name}")
        elif event.type == "session.status_idle":
            print("\n--- Agent done ---")
            break
```

This demo stops at the first idle event. A real app should check `event.stop_reason.type` before treating the work as done.